"It's encrypted, so we're finished, right?" a project lead at a solar installation company asks after the team links Claude to its internal site-survey tools. The developer is not sure how much protection comes built in.

That link is an MCP tunnel, a Claude Platform feature in research preview that connects Claude to MCP (Model Context Protocol) servers. Its architecture supplies three strong defaults: outbound-only connectivity, end-to-end encryption and IP validation. Those defaults are not the whole picture, because the overall security of the tunnel stack, the components the company runs itself, also depends on how it is configured and operated. The team's remaining work includes requiring OAuth on each MCP server, narrowing `upstream.allowed_ips`, rotating the server certificate and tunnel token, monitoring logs, and keeping images updated.